Categories 7 and 8 of the default 8-category framework in the launch-review skill of Anthropic's product-legal plugin (claude-for-legal repository) are Marketing claims and AI governance. Marketing claims asks whether any claims need substantiation, and it is auto-skipped if there is no marketing component. AI governance asks whether the launch uses AI in any form, whether the use case is in the registry, whether an AIA is done and whether vendor AI terms were reviewed. It is auto-skipped if Step 2 of the workflow, where Claude checks for AI use, detected no AI component.